# Code Review: A Setup Call That Rebuilds the Old MCP Handshake

A contributor updating a Model Context Protocol (MCP) server for the stateless version described in SEP-2575 ("Make MCP Stateless", created 2025-06-18, Final) submitted this pseudocode:

```text
on first request from a client:
    negotiate version, exchange capabilities, remember both for this connection

on tools/list:
    look up what was remembered for this connection
    build the response from it
```

**Comment 1: the server retains session state.** SEP-2575 adopts Wikipedia's definition of a stateless protocol, in which a receiver must keep no session state from previous requests and the sender transfers what is relevant. Here `tools/list` makes sense only with reference to an earlier message, so it cannot be understood in isolation.

**Comment 2: the application may still have state.** The fix does not require a stateless application. Most of the web is built on HTTP, which is itself stateless. State has to stay out of the protocol, which means putting it in the request or, failing that, sending a reference to state that the server or client tracks.

**Comment 3: one call does everything.** The authors of SEP-2575 weighed keeping a monolithic handshake RPC with added parameters and logic, and they rejected it. A do-it-all RPC is difficult to build, test and evolve, and it makes the simplest clients aware of the protocol's most complex features.

**Comment 4: follow the intended structure.** The proposal assigns a single, well-defined responsibility to each component so that MCP is modular, flexible and understandable. Clients take only the pieces they need, in keeping with the "pay as you go" principle. A mandatory setup step defeats that.

**Verdict.** Changes requested. Check the revision against the current MCP specification, because SEP-2575 does not reflect changes made after finalization.